**Loading a sibling package's CLAUDE.md and rules**

To have Claude Code load the CLAUDE.md and rules files of a sibling such as `../shared`, add the directory at launch and turn on instruction loading in the same command:

```bash
CLAUDE_CODE_ADDITIONAL_DIRECTORIES_CLAUDE_MD=1 claude --add-dir ../shared
```

This covers directories added with `--add-dir`, and those added with the `/add-dir` command too. Directories named in the `additionalDirectories` setting are outside its reach, because `CLAUDE_CODE_ADDITIONAL_DIRECTORIES_CLAUDE_MD` does nothing for them.